A backend developer, Aisha, is sketching a service that AI applications will call through the Model Context Protocol (MCP). Her draft assumes that each caller announces what it supports once at the start and that the server must remember this for all later messages.

That assumption doesn't match the base protocol in the MCP specification version 2026-07-28, which has three traits:

- Messages use the JSON-RPC format.
- Requests are stateless and self-contained.
- Capability negotiation happens per request.

For Aisha's MCP server (a service providing context and capabilities), this means treating every incoming JSON-RPC request as complete in itself. The capabilities of the client, which is the connector inside the LLM application, are settled for each request instead of being carried over from an earlier exchange. She can redraw her design around those rules.